Cross-account replay of thinking blocks is restricted on Claude Haiku 5.5. A thinking block from this model works only in the account that produced it or in an account linked to that one. The limit matters solely to developers who store conversations and replay them through a different account. They should send each stored conversation through the account that produced it.